Six contractors build features for a garden-center plant-care app, each with a separate API key in the same Claude Platform workspace. The lead wants every call to run in one location and is tired of checking for it in code review.

Two workspace settings enforce a geo policy across all keys in a workspace. `allowed_inference_geos` lists the geographies where inference may run, and a request naming any other `inference_geo` gets a 400 error. `default_inference_geo` applies when a request omits the parameter, and it must be one of the allowed geos.

In the Claude Console, the lead opens `platform.claude.com/data-controls/residency`, selects the workspace, sets **Allowed** and **Default** under **Inference geo**, then clicks **Save** and **Confirm**. On Claude Models on Google Cloud (Anthropic managed), both settings are read-only. These workspace controls, together with the per-request `inference_geo` parameter, replace the legacy organization-level US-only opt-out.